**Q: I show `effort.level` in my Claude Code status line. I used `ultrathink` and the value didn't move, and in another session the field vanished entirely. What does it really report?**

`effort.level` in the status line JSON is the reasoning effort level set for the session: `low`, `medium`, `high`, `xhigh` or `max`. It doesn't reflect a level that a skill, a subagent or `ultrathink` set, which explains your first observation. The field is absent when the current model doesn't support the effort parameter, which accounts for a missing value.

Three more rules apply. If you set a level the model doesn't support, the field shows the level Claude Code ran instead. A level you change appears there even before it starts. With a level in `CLAUDE_CODE_EFFORT_LEVEL`, the field shows that level.